`AskUserQuestion` is one of Claude Code's built-in tools. Claude uses it to ask you multiple-choice questions, either to gather requirements for a task or to clarify something ambiguous. By default, a question asked through `AskUserQuestion` stays open until you answer it.